**Quick one: which login should Claude Code use when it sends `anthropic-user-profile-id`? My claude.ai account is already set up on the box.**

Don't use the claude.ai login for this. When Claude Code or the Claude Agent SDK sends a user profile ID, which is the `uprof_` value that attributes requests to one of your end customers, authenticate with a credential from the organization that created that user profile. For sending IDs, any credential from that organization that can call the Messages API works.

Two related rules apply. The custom header covers the entire process, so each end customer needs a process of its own. On Amazon Bedrock, contact your account team instead of setting the header this way.